A physician reviewer testing an AI assistant on practice cases notices something odd. Even on a request he considers weak, the tool never suggests turning it down, and he wonders whether it is broken.

This is the intended default of the Prior Authorization Review Skill in Anthropic's Claude for Healthcare plugin. In default mode the skill recommends only APPROVE or PEND and never recommends DENY. A pended case leads to requests for documentation in place of an authorization number. The decision logic is configurable in the skill's `rubric.md` file, which is where the physician's team would look to review or change it. Whatever the skill recommends is a draft, and the physician can accept, reject, or override it with documented justification.